Update Service Account in the Claude API (`POST /v1/organizations/service_accounts/{service_account_id}`) does not work on archived service accounts. When the `service_account_id` in the path points to an archived account, the endpoint returns HTTP status 400. The restriction covers both fields that are otherwise mutable, so neither `description` nor `organization_role` can be changed on an archived account.